Creating an ad campaign can spend real money, and safety confirmations are how one Claude marketplace plugin addresses that. The confirmations are part of a built-in best practices skill, which also steers campaign creation with workflows specific to each platform and with budget minimums. The plugin is Adspirer, and according to its listing the skill makes sure the user always confirms before real money is spent.